**How to oversee a negotiating agent, following Curative's practice**

Curative, an employer health insurer, runs a provider-contracting agent named Gwen, mostly on Claude Opus. These steps summarize the best practices its team gave in a claude.com article dated November 10, 2026.

1. **Grant less authority than you think the agent can handle.** Gwen started with a human approval queue for any rate above its standard rate template.

2. **Relax the limits gradually.** Curative loosened them in steps and for more deterministic decisions. It then added a rate reviewer, a second agent running on Sonnet that decides whether an above-template rate makes sense. CEO Fred Turner still approves whatever the reviewer doesn't clear.

3. **Make a large message volume auditable.** For hundreds of thousands of messages, Curative recommends three measures: log everything, put a judge agent on every outbound message, and have Claude Code sample the runs. Curative's judge runs on Haiku and reads each communication before it is sent.

4. **Fix the system from outside the run.** Every few days Turner gives Claude Code an unchanged prompt: sample the last 10,000 runs, flag anything weird, and open a PR (pull request) to fix it. "The improvement loops come from running Claude Code over lots of historic conversations and asking how could this have gotten better," he said.

5. **Plan for errors and measure them against the alternative.** CTO Isaac Turner put the standard this way: "The bar isn't perfect. The bar is, if you had a thousand people signing contracts, how many mistakes would they make that you regret?"